A platform can't undo certain cloud links on its own, and they are required when its customers, known as end customers, apply to Anthropic for zero data retention (ZDR) and traffic runs on one of two cloud services. The links connect Google Cloud projects for Claude Models on Google Cloud (Google managed) and AWS accounts for Amazon Bedrock. A third service works through a request to the Anthropic account team, which is asked to link the platform's Foundry organization on Microsoft Foundry.